**Bedrock is marked as supporting the feature I need. Safe to assume Claude Fable 5.2 gets it there?**

That assumption isn't safe. Amazon Bedrock serves Claude Fable 5.2 only through its `bedrock-runtime` endpoint, and Claude Mythos 5.2 is in the same position. A general "supported on Bedrock" therefore doesn't settle the question for these two models. What counts is the list of features that `bedrock-runtime` lacks, given on that endpoint's documentation page.

Automatic prompt caching is a good illustration. Bedrock as a whole is marked as supporting it, yet on `bedrock-runtime` a top-level `cache_control` returns a 400 error, so both models need explicit cache breakpoints there.